**Serving the retry even when the credit token fails**

By default, a Claude Messages API retry whose refusal credit token fails to redeem gets a 400 and is not served. An application that prefers an answer at normal price can relax this and read the outcome from the response's `usage.fallback_credit`. Two errors cannot be relaxed: a malformed token, and sending the token together with `fallbacks`. The setting needs the `anthropic-beta: fallback-credit-2026-07-01` header and is the `mode` field of the `fallback_credit_token` object, where `best_effort` replaces the default `strict`.

```json
{
  "fallback_credit_token": {
    "mode": "best_effort",
    "token": "<value from stop_details>"
  }
}
```